**The `plugin_id` path parameter of Delete Plugin**

`plugin_id` is the single path parameter of Delete Plugin, the Plugins API endpoint `DELETE /v1/organizations/plugins/{plugin_id}` for Claude Enterprise organizations. It is a string holding the ID of the Plugin to delete, and the ID carries the prefix `plugin_`. An example value is `plugin_01JyHfbRkZvD1gW7oTqXc3Ne`. The Plugin that it identifies is deleted permanently, with every version it holds.